**Code review: a script that updates roles through the Claude API**

A teammate submitted this shell script for a Console organization. It calls the Claude API's Update User endpoint, which changes a member's organization role.

```bash
curl https://api.anthropic.com/v1/organizations/users/$USER_ID \
    -H 'Content-Type: application/json' \
    -H 'anthropic-version: 2026-10-21' \
    -H "Authorization: Bearer $ANTHROPIC_API_KEY" \
    -d '{"role": "admin"}'
```

**Blocking: the role value.** The body asks for `admin`, which cannot be assigned through the API. Console and API organizations accept `user`, `developer`, `billing` and `claude_code_user` here. The same call, setting the member's role to `user`, is valid:

```bash
curl https://api.anthropic.com/v1/organizations/users/$USER_ID \
    -H 'Content-Type: application/json' \
    -H 'anthropic-version: 2026-10-21' \
    -H "Authorization: Bearer $ANTHROPIC_API_KEY" \
    -d '{"role": "user"}'
```

**Approved: the URL and headers.** `$USER_ID` fills the `user_id` path parameter of `POST /v1/organizations/users/{user_id}`, so it must hold the ID of the User being changed. The content type, version and bearer authorization headers need no edits.

**Requested: error handling.** The script ignores what comes back. On failure it should print the HTTP status and the value of `error.details.error_code` from the response body. Update User can return `sandbox_egress_restricted` there, with HTTP status 403. The general HTTP errors of the Claude API are possible too, so the script should not assume that every failure carries this code. On success, the body is an `OrganizationUser` object, and printing its `id` and `role` gives the operator a useful record of the call.